A restaurant booking agent has an operation labeled only "Find tables." The developer notices it being called at the wrong moments and with odd arguments, and she is unsure what to change first.

For custom tools in Claude Managed Agents (beta), which are operations you define and your code runs, the `description` is the place to start. Extremely detailed descriptions are by far the most important factor in tool performance. Aim for three to four sentences per tool, and more for a complex one. Cover what the tool does, when to use it and when not to, what each parameter means and how it affects behavior, and any important caveats or limitations.

Her rewrite might read: "Finds open tables at one restaurant. Use it before making a reservation, not to change one. `party_size` filters out smaller tables. Results cover only the next 30 days."